**Q: I'd like to try one of the ready-made skills in Claude rather than writing my own. How do I get one onto my account?**

Ready-made skills are in Claude's Skills directory, which is part of the unified directory for skills, connectors and plugins. Go to Customize > Skills and click the "+" button, then choose "Browse skills." That opens the Skills directory. When you find a skill you want, click its "Add" button, and it's added to your skills list.

After that, the skill shows up in Customize > Skills and is enabled by default. Skills installed this way are view-only, so you can use them but can't edit their contents.